An analyst at a regional development agency has been asked for a briefing with four parts: the global picture of Claude usage, a profile of her own area, a view by type of job, and a comparison with another region. She would prefer one tool for all four.

The Anthropic Economic Index plugin for Claude covers each part. It queries the Anthropic Economic Index, a public dataset measured from Claude conversations, and it provides:

- worldwide usage patterns, for the global picture;
- country and subregion profiles, for a particular place;
- occupation and task breakdowns, for the view by job;
- side-by-side regional comparisons, for setting regions against each other.

The plugin is read-only, so she can retrieve this data about Claude usage but cannot modify it. She adds it to Claude from the Claude marketplace on claude.com.